**If I try out new seat assignments with Claude in Robin, won't that immediately change the floor plan everyone sees?**

No. Scenario planning in the Robin (Workplace) integration drafts seat assignments on a building's floor plan without touching the live plan. Before anything goes live, you can review exactly what the draft would change, including any bookings it would cancel. You can also invite collaborators to review the draft, and then publish it when you're ready. Like stack planning, scenario planning is meant for workplace teams that have Robin's planning permissions.